Cash flow integrity is one of the audit categories in the 3-statement-model skill from Anthropic's financial-services GitHub repository. It requires that cash flow statement ending cash equals balance sheet cash, that monthly closing cash equals annual closing cash, and that cash flow statement net income equals income statement net income. Depreciation and amortization (D&A) ties to its schedule, stock-based compensation (SBC) ties to the income statement, changes in accounts receivable, inventory and accounts payable tie to the working capital schedule, and capital expenditure (CapEx) ties to the DA schedule.